How many API calls does it take to unhook a workspace from your own bucket? A developer of a subtitle-generation service had sketched two, one for safety data and one for transcripts. One call is enough.

For customer-owned storage in Enterprise Frontier Safeguards (EFS, in beta), the Admin API keeps two fields under a workspace's `inference_data_privacy` that can name the bucket: `safeguards_storage` and `transcripts_storage`. Each field that names it must be set to type `internal`, separately or together. In Python:

```python
client = anthropic.Anthropic()

workspace = client.beta.organization.workspaces.update(
    "wrkspc_01AbCdEfGhJkLmNpQrStUvWx",
    inference_data_privacy={
        "safeguards_storage": {"type": "internal"},
        "transcripts_storage": {"type": "internal"},
        "human_review": {"type": "enabled"},
    },
    betas=["efs-2026-10-01"],
)
```

The `human_review` entry is included because Anthropic can refuse a detach that leaves Anthropic Human Review off. Before sending the request, the developer responds to the workspace's open Safety Cases and waits until they close.